**Q: We assumed every upload by Claude's browser agent needs a file path on disk. Our app keeps documents under IDs, so are we stuck?**

You aren't. The `file_upload` member of the browser use tool (`browser_toolset_20260801`) has two inputs for files: `paths`, on the filesystem of your executor (the code running the browser), and `document_ids`, for documents your application has staged. A call can carry either or both, but at least one is required. The `target` is a `RefTarget`, an element reference pointing at the file-input element.

The member is disabled by default and should stay off unless you need it. To enable it:

```json
{
  "type": "browser_toolset_20260801",
  "configs": {
    "file_upload": { "enabled": true }
  }
}
```

Keep the executor isolated from sensitive filesystems, because page content can try to manipulate Claude.